An accounting or bookkeeping firm may want to know where one client stands on VAT or Corporation Tax, how much aged debt exists across all its clients, how healthy client data is, or how workflow and team capacity look. The Claude marketplace lists a connector for asking Claude those questions, at the level of one client or the whole portfolio. It is called Dext, and it only reads data.